**A loaner laptop that was told to remember**

At a public library system, a cataloguer borrowed a loaner laptop and chose to skip the extra login check on its browser. The laptop has since gone to other staff, and the library's developer wants the extra check back without tracking the machine down.

The member sign-out endpoint of the Claude Enterprise Admin API, in beta, clears the record of browsers on which a person opted to skip Claude's two-step verification. The next sign-in on such a browser asks for the second step again. With a `write:members` key and the Python SDK:

```python
client = anthropic.Anthropic()

user = client.beta.organization.users.sign_out("user_01AbCdEfGhIjKlMnOpQrSt")
```

A 200 doesn't confirm that this record was cleared. The call also ends the cataloguer's sessions and trusted devices across her whole account, so she will have to sign in again everywhere.